**Q: I saved `block-rm.sh` and configured the hook in Claude Code on Linux. Any setup I'm missing before it'll run?**

Check two things. On macOS and Linux, Claude Code can run the hook script only if the file is executable. Open a shell in your project directory and run:

```bash
chmod +x .claude/hooks/block-rm.sh
```

The second requirement is `jq`. Claude Code sends a command hook its input as JSON on stdin, and the example Bash hook scripts that parse this input rely on `jq`, as in `jq -er '.tool_input.command // ""'`. Install it and confirm it's on your `PATH` before you try `block-rm.sh` or any of the other JSON-parsing Bash examples.